**A shortened or missing agent name in a Managed Agents grant**

An agent whose name runs to 80 characters shows up with only 64 of them in a workload authorization grant, and some grants may have no name whatsoever. Authorization server code for this Claude Managed Agents beta feature has to cope with both cases when it decodes the JWT. The name, something like "Ticket triage", is chosen by the customer that runs the agent and isn't a basis for access decisions. It travels in the claim called `nickname`.